**Q: New here, sorry if this is basic! If I ask Claude to put together something big, like a slide deck or a long report, do I need to sit there nudging it along the whole time? I'm thinking of getting Max.**

You don't have to supervise every step. On the Claude Max plan, you can hand Claude longer tasks that take multiple steps, and it keeps going on them in the background. Reports, spreadsheets and presentations are all examples of work you can hand off this way, so your slide deck and your long report both fit.